Five times the usage of a standard seat is what a premium seat includes on the Claude Team plan, as Anthropic described it on January 28, 2026. That multiplier compares the two Team seat types with each other, not with the Claude Pro plan. For the comparison with Pro, Anthropic said that every Team seat, standard as well as premium, includes more usage than the Pro plan does.